**Q: What should the prompt for a first automated code review say so that a later run can refer back to it?**

The Claude Cookbook's scheduled repository reviewer recipe (Python Claude Agent SDK) gives both the review and its findings ids. The review id is generated per run, embedded in the prompt, and must be echoed back as `review_id`:

```python
import uuid
FIRST_REVIEW_ID = f"review-{uuid.uuid4().hex[:8]}"
```

The prompt asks the agent to read the source files and report correctness or security problems that it can point at a specific file and function. Each finding needs a summary of one or two sentences and an id of the form F1, F2, and so on. The verdict rule is spelled out too: "concerns" when at least one finding is reported, and "ok" when the repository looks clean.